A shift supervisor at a chemical plant plans to take a heat exchanger offline and asks what else would be affected, both before and after it in the process. If the plant has a compiled Timebase Atlas domain, the query-atlas component of the Timebase Atlas plugin on the Claude marketplace answers this kind of question. It writes a query in Cypher and runs it with `ExecuteCypherQuery`. The questions it covers include what exists, what is connected to what, and upstream and downstream impact traces. The supervisor's question is an impact trace in both directions. The listing describes query-atlas as working on a compiled domain, so the model needs to have been compiled first.